**How do I pin a plugin in my Claude Code marketplace to an exact commit? Can I paste the short hash?**

Use the `sha` field, and give it the full 40-character lowercase commit SHA rather than a short hash. The `github`, `url`, and `git-subdir` plugin sources in `marketplace.json` all share two fields for choosing what gets checked out. `ref` names a branch or tag and defaults to the repository's default branch. `sha` names a commit. If you set both, Claude Code checks out `sha`.

To follow a branch or tag without pinning a commit, set `ref` alone:

```json
{ "name": "formatter", "source": { "source": "github", "repo": "your-org/formatter", "ref": "main" } }
```